**Routing Results for the Three Test Tickets in "Basic workflows"**

The routing example in the Claude Cookbook notebook "Basic workflows" (December 19, 2024) ran three support tickets through an LLM classifier that picks one of four specialist prompts. In the recorded output, each ticket landed with a different specialist. John's login problem went to "account," Sarah's unexpected card charge went to "billing," and Mike's question about bulk data export went to "technical." The fourth option, "product," was available every time but was chosen for none of the three tickets.